**Reading HTTP status codes from Claude Models on Google Cloud (Anthropic managed)**

A connection from Claude Desktop on 3P (version 19.9903.0 or later) to Claude Models on Google Cloud (Anthropic managed), the Claude API that Anthropic operates and Google Cloud bills, depends on a few values: a Google Cloud project ID, a Claude workspace ID, a model ID such as `claude-sonnet-5-5`, and Google credentials. Each HTTP status narrows down which of them deserves attention.

HTTP 400, for example `Invalid workspace ID`, directs you to the identifiers. The workspace ID must match the one in the Claude Console, where it appears under **Settings > Workspaces**, and the project ID and model ID must be right too.

HTTP 401, or missing or expired credentials, concerns the credential. For every method other than in-app Google sign-in, the check follows the method: a gcloud user needs a current gcloud sign-in, a helper script must print a current token, and the credential that a credentials file holds or points to must still be valid.

HTTP 403 sends you to the project. Confirm that the project ID is right, that `claude.googleapis.com` is enabled on it, and that the account holds `roles/claude.user` there.

HTTP 404 involves all three identifiers again, namely project ID, workspace ID, and model ID, and adds one more question: whether your organization has access to the model.

The project ID appears in the checks for 400, 403, and 404, so it is worth confirming for any of the three. Model access appears only under 404, and the role check only under 403.